A developer who just wants to show Claude's streamed words to a user on Amazon Bedrock does not have to process all the event types that `converse_stream` emits. As long as the job is basic text generation, only one kind matters, because only it carries the actual generated text chunks. That kind is `contentBlockDelta`, and a Python loop over the `converse_stream` response can pick it out by key:

```python
for event in response["stream"]:
    if "contentBlockDelta" in event:
        print(event["contentBlockDelta"]["delta"]["text"], end="")
```